Hundreds of thousands of dollars a year was the projected saving from an AWS cost management analysis tool that took Smartsheet's engineers 30 minutes to build. A second example of time saved was code documentation, which fell from two weeks of work to four hours. The Smartsheet case study gives both examples when describing how the work management company's engineering team used Claude Code.